# The clocks behind a Linked billing access token

Several timings govern a customer's OAuth access token in Linked billing, a feature of the Claude Platform OAuth beta. Each is measured from a different moment, and mixing them up produces wrong expiry times or surprising `401` responses.

**Measured from sending the refresh.** A refresh response contains `expires_in` and `refresh_token_expires_in`. Add each to the time at which the refresh was sent, not the time at which the answer came back. In Python, capture the time just before the request:

```python
issued_at = int(time.time())
# ... send the refresh, then parse the response into body ...
expires_at = issued_at + body["expires_in"]
refresh_expires_at = issued_at + body["refresh_token_expires_in"]
```

If the request leaves at Unix second 1,000 and the response arrives at 1,003, the base is 1,000. That same request omits the `scope` parameter, and it carries a client assertion (the JWT that authenticates the app) read again from its file for this refresh.

**Measured from the refresh taking place.** Within a few minutes, the earlier token draws a `401`, so the `expires_at` stored with it is no promise that it still works. A client that uses a sandbox's credentials file can reread it and send the request with the new token. The TypeScript and C# SDKs on their own fail that one request, and it has to be sent once more.

**Measured back from `expires_at`.** Two limits count down to expiry:

- The Anthropic SDK reads the credentials file again in the last 2 minutes. In Java the window is the last 30 seconds.
- A token written to the file needs more than 30 seconds of life remaining.